**How much of Grafana does the Claude Code plugin cover? I'd like the full list of areas before I suggest it to my team.**

The Grafana (self-hosted) plugin for Claude Code covers nine major tool categories. They are Dashboards, Datasources, Prometheus, Loki, Alerting, Incidents, OnCall, Navigation and Annotations. The plugin's 40+ tools come from the official Grafana MCP server, which the plugin runs from the `grafana/mcp-grafana` Docker image. Prometheus and Loki each count as a category of their own, separate from the general Datasources category, and the same is true of Alerting, Incidents and OnCall, which are three distinct entries among the nine.